A polling loop needs a rule for when to keep waiting. For a Claude Managed Agents (beta) session working toward an outcome, where a grader scores the agent's artifact against a rubric, the loop should continue as long as the evaluation is incomplete. The retrieved session shows that state in the `result` of each `outcome_evaluations` entry, which stays at `pending`, `running` or `evaluating` until the evaluation completes.